**Q: `doctor` passes on all our gateway pods. What's the sequence for locking the egress policy to the forward proxy on a live Claude Enterprise MCP tunnel?**

Assuming this is a Helm install and you added the forward proxy under `mcpServers` in the chart's egress policy, there are three steps, in this order:

1. Edit `values.yaml` so that `networkPolicy.egress.anthropic` holds the forward proxy's IP ranges and port.
2. Take the forward proxy, and nothing else, out of `networkPolicy.egress.mcpServers`.
3. Apply the change to the running tunnel stack.

Together they remove the pods' direct route to Anthropic. The precondition is the one you've already met: the tunnel client's `doctor` check must show that each pod uses the forward proxy.